`anthropic-workspace-id` is a request header that the Create External Key example sends on Claude Platform on AWS, where the call creates an external key config for your organization. Its value comes from the `ANTHROPIC_AWS_WORKSPACE_ID` environment variable. The same request also declares the JSON content type and the API version `2026-10-21`.

```bash
-H 'Content-Type: application/json' \
-H 'anthropic-version: 2026-10-21' \
-H "anthropic-workspace-id: $ANTHROPIC_AWS_WORKSPACE_ID"
```